A chief technology officer already calls Claude directly and asks her architect what a second provider would add. The architect cites Delight.ai, which runs Claude through both Amazon Bedrock and the Anthropic API. Clara Park of Sendbird's AI/ML team named four things Bedrock gives the company: additional enterprise-ready infrastructure, regional flexibility, compliance alignment for some customers, and another capacity path for reliability.

She said running both paths improves reliability in two ways. The first is provider-level redundancy, meaning a slowdown or throttling event on one route doesn't automatically reach the customer. The second is more regional and infrastructure flexibility than a single path allows. These are Park's claims about Delight.ai's own setup, where an internal proxy chooses the route for each request.